**What does "Now using credits" mean in Claude?**

*Expected the usual limit error and got this text. What changed?*

You have usage credits enabled on your paid Claude plan, and you have just passed one of the plan's limits. Usage credits let requests continue at pay-as-you-go pricing, so Claude shows a notice in place of the limit-reached error. The notice reads either "5-hour limit resets [time] - continuing with usage credits" or "Now using credits. Your plan limit resets [day] at [time]". Both give the time your plan limit resets. Without usage credits you would have seen an error such as "5-hour limit reached - resets [time]".